**Only deploying my Agent Skill on Claude Sonnet. What's the test criterion?**

Ask one question while you run it: is the Skill clear and efficient? That is the testing consideration for Claude Sonnet, the balanced model.

The check exists because Skills act as additions to models, so a Skill's effectiveness depends on the model it runs on. Try it with real usage on Sonnet and judge the instructions on those two qualities, clarity and efficiency.

Should your plans expand later, test again on each added model, since the questions differ. For Claude Haiku (fast, economical) the question is whether the Skill provides enough guidance, and for Claude Opus (powerful reasoning) it is whether the Skill avoids over-explaining.